A platform engineer named Ingrid wants her company's Claude agents to run their work on the company's own machines. A colleague wants to be notified of agent events without polling, and a third wants to pass secrets as environment variables. They share one Go module.

All three needs belong to Claude Managed Agents (CMA), and the Anthropic Go SDK (anthropic-sdk-go) added them in stages:

- 1.41.0 (2026-05-06): multiagents, outcomes, webhooks and vault validation.
- 1.44.0 (2026-05-19): self-hosted sandboxes, with sandbox helpers in the client.
- 1.50.0 (2026-06-09): deployments and environment variable credentials.

Ingrid's self-hosted sandboxes need 1.44.0, the webhooks need 1.41.0, and the environment variable credentials need 1.50.0. The shared module should use 1.50.0 or later, which also means Go 1.24, required since 1.47.0.